The Claude Code workspace is a Claude Platform workspace that Anthropic creates automatically. It appears the first time a member of the organization signs in to Claude Code with a Claude Console account, and that member is added to it. Each member who signs in to Claude Code afterward joins in the same way. Its job is to keep Claude Code traffic apart from the organization's other API workloads.